# Reading the output: success signals for a Docker Compose MCP tunnel CA swap

On a Claude Enterprise MCP tunnel, the tunnel stack never renews the certificate authority (CA), and requests fail when it expires. For a Docker Compose install whose CA the setup component created, operators delete that CA and rerun setup. Two lines of output decide whether it is safe to continue.

Before starting, compare the `setup` service and `.env` with the reference deployment. Permitted differences are your own values, forward proxy lines and a `COMPOSE_PROJECT_NAME` line. Record the old fingerprint, confirm room under the two-CA limit, and have the Owner-created setup token ready. All commands run in the deployment directory on the first host, from a terminal with OpenSSL 3.

```bash
sudo rm data/ca.crt data/ca.key
(
  printf 'Setup token: '; read -rs API_TOKEN; echo
  export API_TOKEN
  docker compose run --rm -T -e API_TOKEN setup </dev/null
)
```

The removal is permanent, and nothing can renew the server certificate until setup passes, so leave no gap between the two commands.

**Signal one: `init completed successfully`.** The setup log ends with this line on success. If setup fails, correct the error and run it again. Working traffic proves nothing at this point: the proxy goes on serving its existing certificate until it expires, and the daily renewal first reports the fault 30 days before that date.

**Signal two: `OK`.** This check confirms that the stored CA signed the stored server certificate:

```bash
sudo openssl verify -no-CApath -no-CAstore -CAfile data/ca.crt data/tls.crt
```

Continue only on `OK`. For any other output, leave every certificate unrevoked.